Unchanged code and an unchanged prompt can still yield different results after a model upgrade. Consider a prompt with a strict ceiling on how long a sentence may be. A model that sticks closely to style rules can turn that ceiling into choppy prose. Claude Fable 5.2 is such a model, and this is one reason to check prompts when bringing them over to it.